**Q: I turned on the advisor under `multiagent_20261001` to try it. Since it's off by default, deleting those lines from my Terraform should switch it back off, shouldn't it?**

It won't. For the `anthropic_beta_agent` resource of the Anthropic Terraform provider, removing a setting of `multiagent.multiagent_20261001` from the configuration keeps its current value, so your advisor stays enabled. That rule covers all three optional settings. `advisor` decides whether the session's primary thread can consult an advisor model and defaults to disabled. `subagents` decides whether the agent can spawn session threads and defaults to enabled. `workflows` decides whether the agent can start workflow runs and also defaults to enabled. To turn the advisor off, state it explicitly:

```terraform
multiagent = { multiagent_20261001 = { advisor = { disabled = {} } } }
```